A screenwriting assistant on Claude Opus 5 holds an entire draft in its conversation and relies on prompt caching, which reuses parts of a request that were already processed. The developer notices that the cached conversation is lost each time a writer presses "check continuity." That button changes one thing in the Claude Messages API request: `tool_choice` goes from `{"type": "auto"}` to `{"type": "any"}` so that a tool call is required.

That switch is the cause. Changing `tool_choice` between requests invalidates the cached messages, while the tool definitions and the system prompt stay cached. To avoid this invalidation, the developer can hold `tool_choice` at `auto` on every turn and have the button add a `user` message that asks for the continuity tool by name. The request is not a guarantee, so the code should look for a `tool_use` block in the response.